# Step-up authorization for MCP servers connected to Claude

A user can be signed in to a Claude connector and still hold a token too narrow for the tool being called. Failing the call is one response. The Model Context Protocol (MCP) specification offers another, the Step-Up Authorization Flow, in which the server asks Claude to re-authorize the user for more scope. The request comes from the gate in the server's HTTP handler, the check that runs before the MCP SDK sees the call:

```http
HTTP/1.1 403 Forbidden
WWW-Authenticate: Bearer error="insufficient_scope", scope="orders:write"
```

Claude prompts the user to re-authorize. Once the user consents, Claude retries the same tool call with the new token.

Two sets of scopes are combined in that re-authorization request. One is whatever the `scope` parameter of the `403` challenge names. The other is the discovery scope, meaning the `scope` parameter on the server's initial `401` `WWW-Authenticate` response or, when the server sends none, the `scopes_supported` field of its protected resource metadata. Claude asks for the union of the two.

Scopes that a user picked up in an earlier step-up are not reliably carried into the next one. For that reason the challenge should name every scope the user still needs together with the newly required ones, and not just the single missing scope. The MCP specification recommends this approach, and it spares the server from depending on the client to remember the rest.

A challenge that carries `error="insufficient_scope"` without any `scope` parameter is still recognized as step-up. Claude then runs its normal scope selection, which tries the discovery-time `WWW-Authenticate` scope first, the protected resource metadata's `scopes_supported` second, and the authorization server metadata's `scopes_supported` last.